**Q: Productivity plugin for Claude: how do I get my tasks and its memory up to date?**

Run the plugin's `/update` command:

```
/update
```

It does two things: it syncs your tasks, and it refreshes Claude's memory from your current activity. The Productivity plugin syncs with your calendar, email and chat, and it also includes `/memory-management`, the two-tier memory system that lets Claude save what it learns about how you work. Keep the two straight: `/memory-management` is the memory system itself, while `/update` is the command that brings tasks and memory in line with what you're doing now.